**Does picking a self-hosted sandbox narrow my model choices on Claude Platform on AWS? I'd like `claude-sonnet-4-6` for one agent and `claude-opus-5-6` for another.**

It doesn't narrow them. On both the Claude API and Claude Platform on AWS, self-hosted sandboxes are available through the Managed Agents API for all models, meaning every Claude model that Claude Managed Agents supports. That includes `claude-sonnet-4-6` and `claude-opus-5-6`. You configure the model on the agent, not on the environment.

The status is beta on every model and on both platforms, and the feature requires the `managed-agents-2026-04-01` beta header. Authentication does differ on AWS: the worker process that runs tool calls on your infrastructure uses AWS IAM (SigV4) or an API key generated in the AWS Console, because environment keys from the Claude Console don't work there.